Agreeing to terms of service might take a few clicks, and a single Claude API response from the computer use toolset (`computer_toolset_20260801`) can contain a whole multistep sequence. An approval check that happens only between turns could therefore come after the consequential action is already done. Applications that require a human's confirmation should place the check inside the execution loop, ahead of every `tool_use` block in the batch action.